**Q: Now that inline definitions exist, I plan to define each tool in a message right when Claude needs it. Good pattern?**

Not for tools you already know about. On the Claude Messages API, anything known at the first request should be declared in `tools`. To hold one back, declare it with `defer_loading: true`, which keeps it withheld, and surface it later with a `role: "system"` message that adds it by reference:

```json
{
  "role": "system",
  "content": [{
    "type": "tool_addition",
    "tool": { "type": "tool_reference", "name": "get_weather" }
  }]
}
```

Reserve definition by value, where `tool_addition` carries a full `tool_definition` under the `inline-tools-2026-09-15` beta header, for tools that are unknown at the first request or that change afterward. Leave at least one tool in `tools` non-deferred.